A mobile developer updates her terminal coding tool, opens the menu for editors, and cannot find the editor name she has picked from it for months. An unfamiliar name is listed instead, and she wonders whether the entry was dropped.

It was renamed. Claude Code 2.1.162 renamed Windsurf to Devin Desktop, following the editor's rebrand. The new name appears in three places in Claude Code: the `/ide` menu, the `/terminal-setup` command and the `/scroll-speed` command. Where those three used to say Windsurf, from version 2.1.162 they say Devin Desktop, so that is the entry she should look for when she opens `/ide` or runs either of the other two commands.